Tomás is tuning the wording of a rule for Claude Code. He edits his `--append-system-prompt` text and relaunches with `--continue`, yet the new wording isn't applied.

The cause is recording. By default, Claude Code records the system prompt on a conversation's first request and reuses it until the conversation is compacted. The CLI flag `--system-prompt-snapshot`, which requires v2.1.257 or later, controls this. Its default, `on`, reuses the recorded prompt where recording applies. Passing `off` rebuilds the prompt on every request, which suits his iteration:

```bash
claude --continue --append-system-prompt "Draft rules" --system-prompt-snapshot off
```

Recording doesn't apply everywhere. Outside cloud sessions, starting with `--bare` keeps it off unless he passes `on`. Before v2.1.268, the flag had no effect in sessions that don't fetch feature flags, including those on Amazon Bedrock, Google Cloud's Agent Platform, and Microsoft Foundry.